One URL helper serves a whole grant-proposal builder: it takes any resource and appends `/events/stream`. It works for the main conversation, but the side panel meant to show the budget-section subagent gets a 404.

Claude Managed Agents uses different suffixes for its two real-time SSE streams:

```
GET /v1/sessions/{id}/events/stream             session level
GET /v1/sessions/{sid}/threads/{tid}/stream     one thread
```

The helper produced `/threads/{tid}/events/stream`, a path that does not exist. `/events/stream` is session level only, and a thread's stream ends in plain `/stream`.

The fix is a separate branch for threads. Thread endpoints are beta-gated, so the request must also carry the managed-agents beta header, or the corrected path returns 404 as well. Both endpoints accept `event_deltas[]` for live previews of text as it is generated. In a shell, the URL needs quoting or the brackets encoded as `%5B%5D`.